Every other tool on the build server picks up the cloud login without help, yet a new Rust job that writes captions for a wildlife photo archive seems to have no credentials at all. Its client for the cloud platform was created with `Client::builder()`.

That constructor is the cause. In the Claude API Rust SDK (beta), a platform's `Client::builder()` does not look for any credentials. The two entry points that do are the platform's `Client::from_env()` and `ClientBuilder::from_env()`, and they find the default AWS or Google credentials. The builder form allows further settings before `build()`. On Amazon Bedrock, with the `bedrock` Cargo feature enabled, that looks like this:

```rust
let client = anthropic::platforms::bedrock_mantle::ClientBuilder::from_env()
    .region("us-east-1")
    .build()?;
```

If the captioning job uses a model found only on `bedrock-runtime`, such as Claude Opus 5.6, it starts from the `bedrock` module instead.